**Running clearing, compaction and memory in one agent session**

A long-running agent on the Claude API may need to discard stale tool output, condense its conversation and keep notes for later sessions, all at once. The three features layer. The Claude Cookbook context engineering guide (March 20, 2026) showed this in Python by enabling two betas and listing a clearing edit next to a compaction edit under `"edits"` in `context_management`, with the memory tool active alongside them. The beta flags were:

```python
betas=["context-management-2025-06-27", "compact-2026-01-12"]
```

The edits were of type `clear_tool_uses_20250919` for tool-result clearing and `compact_20260112` for compaction.